**Using `type` to classify Claude API stream errors**

The error's `type` is what distinguishes one stream error event from another in the Claude API SDKs. Status-specific classes can't do that job, and neither can the class for an error code, because such an event never matches them. Its HTTP status is either the 200 that the stream began with or absent. In Go, the accessor is `Type()` on the `*anthropic.Error`.

```go
var apierr *anthropic.Error
if errors.As(stream.Err(), &apierr) {
	fmt.Println(apierr.Type())
}
```